Priya builds the internal tools for a travel agency's support desk. She is embedding a frame in which support staff will view a customer's browser, and she needs to know which browser permissions that frame has to carry.

She is using the Zoom Cobrowse SDK, where agents connect through a Zoom-hosted agent portal loaded in an iframe. The get-started guide for the SDK in the Zoom plugin (in the GitHub repository anthropics/knowledge-work-plugins) says the iframe's `allow` attribute must include five permissions: `autoplay *` for auto-playing media, `camera *` for camera access, `microphone *` for microphone access, `display-capture *` for screen capture, and `geolocation *` for location services.

```html
<iframe
  id="agent-iframe"
  width="1024"
  height="768"
  src=""
  allow="autoplay *; camera *; microphone *; display-capture *; geolocation *;"
></iframe>
```

Her script sets `src` to the portal URL after it fetches the agent's token.